So that its truncation marker fits inside the OpenTelemetry SDK's own length limit, Claude Code (v2.1.214 or later) shortens content-bearing telemetry attributes to the lowest cap it finds. A low limit meant for spans alone, in `OTEL_SPAN_ATTRIBUTE_VALUE_LENGTH_LIMIT`, or for log records alone, in `OTEL_LOGRECORD_ATTRIBUTE_VALUE_LENGTH_LIMIT`, therefore affects every signal. The other values in the comparison are Claude Code's `CLAUDE_CODE_OTEL_CONTENT_MAX_LENGTH` and the general SDK variable `OTEL_ATTRIBUTE_VALUE_LENGTH_LIMIT`.